Sorting past transcripts into a library, folders, workspaces and tags is covered by tools named `open_library`, `list_folders`, `move_to_folder`, `list_workspaces`, `move_to_workspace` and `list_tags`. Working on the text itself falls to `get_transcript`, `edit_transcript`, `export_transcript`, `find_in_transcripts` and `edit_subtitles`. Both groups appear in the tool list of Scriptivox, a transcription plugin in the Claude marketplace.